**Q: What's the Go call to fetch RBAC groups for an org? Need both single and list.**

Both are beta methods on `client.Beta.Organization.RBACGroups` in the Anthropic Go SDK, where RBAC stands for role-based access control. For a single group, `Get` takes a context and the group ID as a string. It calls GET /v1/organizations/rbac_groups/{rbac_group_id} and returns `*anthropic.BetaRBACGroup`. For many groups, `List` takes a context and an `anthropic.BetaOrganizationRBACGroupListParams` query. It calls GET /v1/organizations/rbac_groups and returns `*pagination.PageCursor[anthropic.BetaRBACGroup]`, a page of groups, not a plain slice.

```go
group, err := client.Beta.Organization.RBACGroups.Get(ctx, rbacGroupID)

var query anthropic.BetaOrganizationRBACGroupListParams
page, err := client.Beta.Organization.RBACGroups.List(ctx, query)
```